A developer who wants to begin from an application that can be deployed, and that is already built with the Claude API, should look on GitHub. The repository is named `claude-quickstarts` and sits under the `anthropics` account, so its full address is https://github.com/anthropics/claude-quickstarts. Claude Platform refers to this collection of deployable applications as Quickstarts.